The Binder Gauntlet guide in Anthropic's `anthropics/life-sciences` repository sets two criteria for the diversity and originality of a miniprotein design panel. The panel should be structurally varied, and the report should say how Claude measured variety. Also, no design may share long stretches of sequence with the target, its natural partners or any binder in the structures or controls the user supplied, and the report says how this was checked. A wider novelty search is left to the user as a hand check.